# Pull request description: route analysis and bulk jobs off the customer's token

## Background

Our app uses linked billing, a beta Claude API feature that charges requests to a customer's Claude organization. Until now one client sent everything with the customer's OAuth access token. Two new job types don't fit that path.

## Changes

**Spreadsheet analysis jobs** use billable code execution features. Billing these to a customer returns `400 invalid_request_error`, so they now go out as our operator service account (the service account that operates our OAuth app), billed to us.

An earlier draft kept the customer's token and set `bill_to: "self"` in `billing_policy`. The Claude API rejects that pairing with a `400 invalid_request_error` that has no error code. The credential itself has to change for any request that we pay for.

**Bulk tagging jobs** use Message Batches and needed two fixes:

1. The endpoint doesn't take a customer's access token and answers `403 permission_error` with no code. Batches are now created as the operator service account.
2. Requests inside a batch can't bill a customer. Any that try come back as an `errored` result with `invalid_request_error`, so batch requests are billed to us.

**Chat requests** stay on the customer's token. They no longer send `anthropic-user-profile-id`, which a token request doesn't need. That also removes a way to name some other customer's profile by accident, which returns the codeless `400` as well.

## Risk for reviewers

Both new routes assume that our organization can pay for its own requests. An organization that Anthropic has limited to billing customers can't, so the analysis route would have no fallback there. Such an organization also can't use Message Batches at all: creating a batch returns `403 permission_error` with no error code.